A developer who needs embeddings for an application built with Claude has to pick an outside vendor, because Anthropic does not offer an embedding model. The recommended approach is to evaluate several vendors against the use case at hand before choosing. One candidate with many models and capabilities, and the provider that Anthropic's embeddings guide covers in detail, is Voyage AI by MongoDB.